UI/customization and media are two symptom buckets in the Zoom plugin's Meeting SDK triage intake, which is part of the partner-built Zoom plugin for Claude. Under UI/customization the intake lists "hide meeting info", "hide passcode/invite URL" and "remove buttons". Under media it lists "no audio/video", "screen share problems" and "performance/cpu". The other two buckets are signature/auth and web environment.